The ip-clause-review skill of the `ip-legal` plugin, found in Anthropic's claude-for-legal GitHub repository, reviews the intellectual property clauses in MSAs, SOWs, licenses and contractor agreements. A companion skill, oss-review, looks at code rather than contracts: it checks the open source licenses in a repository against the practice's open source (OSS) policy. Both return drafts for an attorney to review.